**Prompt evaluations as a supply of examples**

A prompt evaluation runs a Claude prompt on test cases and scores the outputs. Its HTML report lists each test case with its criteria, Claude's output and a score. That report is a good place to find examples for the prompt itself. Look for the outputs that scored 10, or the highest score available if none reached 10, and add those input/output pairs to the prompt as examples. They help Claude understand what "perfect" looks like for that specific task.